**The shape of a math lesson plan in `k12-lesson-plan-creation`**

`k12-lesson-plan-creation` is one of the agent skills in Anthropic's k12-teacher-skills repository, and it builds classroom-ready, standards-aligned lesson plans. Its math reference file prescribes five sections, and they are the same whether the teacher is IM-confirmed (judged likely to be using the Illustrative Mathematics curriculum) or not IM-confirmed.

The plan opens with **At a glance**. The standard is quoted verbatim here, inside a `special` callout, and this is the only verbatim quote; everywhere else a standard appears as its code plus a short gist. The section also names each material plainly, names the SMPs (Standards for Mathematical Practice), and gives a one-line arc of phases with minutes, so that the shape of the period is visible before any detail.

**Learning goal** follows with three items: a Big Idea, which is the enduring understanding in one sentence; a SWBAT ("students will be able to") statement; and a Prerequisite, written as the prior standard's code plus one plain sentence on what students can already do and how today builds on it.

**Vocabulary & anticipated challenges** gives 3–5 key terms with brief definitions, then 2–3 misconceptions, each in three parts: *What students do*, *Why it happens* and *Teacher move*.

**Lesson sequence** holds the teaching phases.

**If you adapt this lesson** comes last, after the exit ticket. It names the 2–3 parts that the lesson depends on, each as a noun phrase with brief reasoning, and one of them is the central representation (the visual or model that students work with) with its one-sentence why. The rationale sits at the end because a teacher who is prepping reads the arc first and the reasoning second.